**Q: The C++/CLI wrapper patterns in the Zoom plugin's Windows guide only work with Zoom's SDK, right? I have a different native library to wrap.**

No, they are meant for your case too. The UI Integration Guide for Zoom Video SDK Windows, found in the Zoom plugin in Anthropic's knowledge-work-plugins repository, says that it teaches "general C++/CLI wrapping patterns" applicable to any native C++ library. A C++/CLI wrapper is the layer that lets a C# app use native C++ code. The pattern examples use placeholder names such as `ManagedWrapper`, `NativeClass` and `native_sdk.h` in place of Zoom types, so you substitute the classes and headers of your own library.